**Learning which exchange accounts failed to connect to Tres Finance**

When several exchange accounts go to Tres Finance in one batch, the user needs an outcome for each one. Claude is instructed to mark every account as succeeded or failed, to display each failure's `issueType` and `errorMessage`, and then to offer a retry for the failed ones. Those two fields are requested in the `updateBatchInternalAccounts` mutation that creates the accounts:

```graphql
validationResult {
  issueType
  errorMessage
}
```

The instruction comes from tres-wallets-upload, a skill in the TRES Finance plugin for Claude Code.